A robotics startup caps monthly costs for each of its workspaces on Claude Platform, and its runbook says: "HTTP 400 means we hit our own cap." Then an engineer using Claude Code reports a 429 with a `retry-after` header, and the on-call person rules out the cap, going by the runbook.

The runbook misses an exception. Normally, reaching a self-set spend limit (a monthly cost ceiling that the organization chooses) makes Claude API requests return HTTP 400 with the error type `invalid_request_error`. The Claude Code workspace is different, because its limits are checked separately. Claude Code requests that go over that workspace's limit can receive a 429 carrying a `retry-after` header in place of the 400.

The runbook should therefore list both responses, and a 429 seen in Claude Code should prompt a check of the Claude Code workspace's limit.